The draft runbook at a freight-forwarding cooperative reads, "Step 1: shut down the server. Step 2: clean up the sandboxes." Its customs-paperwork agents write running notes to files that they rely on later, and a reviewer suspects the order is wrong.

The reviewer is right. When upgrading self-hosted Claude Managed Agents, sandboxes must be stopped while the server is still running. If the server goes first, the sandboxes lose any memory store files that they haven't saved, and here that would mean the agents' latest notes. The corrected order is to let sessions finish, then stop the sandboxes, with the server up throughout. This holds on both Kubernetes and Docker Compose.

The runbook should also mark the clock correctly: the maintenance window starts at the point where running work is stopped. Extracting the new release and copying settings happen before the window.